**Q: New to the Claude API. I ask for JSON in my prompt, but I have to strip intro text and retry when parsing fails. Is there a faster way?**

Use structured outputs. A prompt asks for a shape, while structured outputs enforce one: you send a JSON schema in `output_config.format`, and the response is constrained to that schema. This saves time in two ways. The reply is only the JSON, so the model has no preamble to generate, and there is no retry for output that fails to parse. Expect the first request with a new schema to take longer, and keep the schema stable, because a changed or rarely used schema pays that first-request wait again.